**How many strict tools can one request carry on Claude Fable 5.2? I remember 256.**

That figure belongs to Claude Opus 5.6. Claude Fable 5.2 allows 20 strict tools, meaning tools marked `strict: true` under the structured outputs feature. A request over the limit returns a 400 error, so a set of 30 strict tools that Claude Opus 5.6 accepts fails once the model becomes `claude-fable-5-2`. The tool count is one example of a wider difference: Claude Fable 5.2 has lower schema complexity limits for structured outputs than Claude Opus 5.6, and going over any of them gives the same 400. Check your requests against the full set of Claude Fable 5.2 limits before migrating, not only this number.